**Handover note: the order in which to build our text editor tool support (Python)**

You are taking over the code that carries out Claude's file operations. Claude's text editor tool, `str_replace_based_edit_tool`, only sends requests through the Messages API, and our Python code performs them. Build it in four stages.

Start with file helpers: small functions that read, write and modify files. Put backup functionality in this layer, since a saved copy is how we recover from a mistake. Take a backup before making changes, and treat it as mandatory before any edit to an important file.

Second comes the handler, which picks an operation by command type. Claude's arguments arrive in the `input` of a `tool_use` block, the content block that represents a tool call:

```python
def handle_editor_tool(tool_call):
    input_params = tool_call.input
    command = input_params.get("command", "")
    file_path = input_params.get("path", "")

    match command:
        case "view":
            pass
        case "str_replace":
            pass
        case "create":
            pass
        case "insert":
            pass
```

Replace each `pass` with a call to the matching helper and return its result.

Third, add security measures. The tool has access to the local filesystem, so this stage cannot be skipped.

The last stage processes Claude's responses. Walk through `response.content`, pick out blocks whose type is `tool_use`, run the handler on each, and wrap the outcome for Claude:

```python
for content in response.content:
    if content.type == "tool_use":
        result = handle_editor_tool(content)
        tool_result = {
            "type": "tool_result",
            "tool_use_id": content.id,
            "content": result,
        }
```

The `tool_use_id` is copied from the block's `id`, which ties each result to the call that produced it. This loop only builds the `tool_result`; sending it back to Claude in the next request is still yours to write.